**Troubleshooting: Claude Opus 4.6 cannot return a 200K-token response**

*What you see.* A job sends a long manuscript to Claude Opus 4.6 through the synchronous Messages API and needs about 200K tokens back in one response. The input fits, yet that much output cannot be obtained.

*Why it happens.* Context size and output size are separate limits. Claude Opus 4.6 has a 1M-token context window, while its maximum output on the synchronous Messages API is 128K tokens.

*First, rule out the input.* Claude Opus 4.6 predates the tokenizer introduced with Claude Opus 4.7, so 1M tokens holds about 750k words. The figures of roughly 555k words or 2.5M Unicode characters describe the current tokenizer and do not apply to this model. Scanned pages are acceptable input, because the model takes text and images. What it returns is always text.

*The fix.* Submit the job through the Message Batches API with this beta header:

```
output-300k-2026-03-24
```

The output ceiling for Claude Opus 4.6 then becomes 300K tokens. The feature is in beta and belongs to the Message Batches API, so synchronous requests stay at 128K.

*Effect on cost.* Batch requests are billed at half price in both directions. The standard $5 input and $25 output per million tokens become $2.50 and $12.50, so 200K output tokens cost $2.50.

*If you switch models.* The header is also supported on Claude Opus 5.5, Claude Opus 5, Claude Sonnet 5.5, Claude Sonnet 5, Claude Haiku 5.5, Claude Opus 4.8, Claude Opus 4.7, and Claude Sonnet 4.6. Check your target against that list.